Fatima, a platform engineer at a retailer, is scripting the full lifecycle of her team's deployed agent setups: make one, look it up, change it, and retire it. Her retirement step calls a delete method that she cannot find.

In the Anthropic TypeScript SDK, beta Managed Agents deployments are managed through `client.beta.deployments`:

```ts
client.beta.deployments.create({ ...params });                 // POST /v1/deployments
client.beta.deployments.list({ ...params });                   // GET /v1/deployments
client.beta.deployments.retrieve(deploymentID, { ...params }); // GET /v1/deployments/{deployment_id}
client.beta.deployments.update(deploymentID, { ...params });   // POST /v1/deployments/{deployment_id}
client.beta.deployments.archive(deploymentID, { ...params });  // POST /v1/deployments/{deployment_id}/archive
```

`list` returns `BetaManagedAgentsDeploymentsPageCursor`, and the other four return `BetaManagedAgentsDeployment`. `create` and `list` take only params, while `retrieve`, `update` and `archive` take the deployment's ID first. This group includes no delete method for deployments, so Fatima writes her retirement step with `archive`.